# Agent and User Compared: Who Does What in Webflow MCP

Webflow MCP connects Claude to Webflow sites. The Webflow listing on the Claude marketplace sums up the division of labor with the sentence "Control stays with you." The table sets the two sides next to each other, as the listing describes them.

| Area | The agent | The user |
|---|---|---|
| Building rules | Follows the Agent Instructions | Writes the Agent Instructions, which say how the site should be built |
| Motion | Adds motion and interactivity to a page | Fine-tunes the result on a visual timeline |
| Finished work | Builds it, and it opens in Webflow's visual editor | Reviews and adjusts it there before publishing |
| Manual editing | Works from the user's prompts | Opens the visual editor at any time to take over by hand |

Two further controls apply to the agent's side. Its work stays within the roles and permissions that the Webflow workspace already has, and each of its actions is entered in the site activity log.

The user's side does not demand prior experience, according to the listing, which says newcomers need not learn Webflow first. It adds that the user is not handed a code export to maintain. What the agent builds is a real website backed by production hosting and a content management system.